**Streaming a request that includes tools (Python)**

*New to the Anthropic Python SDK. How do I give Claude a tool and stream the reply?*

Pass `tools` to the streaming helper, `client.messages.stream`. Each tool here has a `name`, a `description` and an `input_schema`, the schema for its arguments. This example streams Claude Opus 5's text as it arrives:

```python
client = anthropic.Anthropic()

tools = [
    {
        "name": "get_weather",
        "description": "Get the current weather in a given location",
        "input_schema": {
            "type": "object",
            "properties": {
                "location": {
                    "type": "string",
                    "description": "The city and state, e.g. San Francisco, CA",
                }
            },
            "required": ["location"],
        },
    }
]

with client.messages.stream(
    model="claude-opus-5",
    max_tokens=1024,
    tools=tools,
    tool_choice={"type": "any"},
    messages=[
        {"role": "user", "content": "What is the weather like in San Francisco?"}
    ],
) as stream:
    for text in stream.text_stream:
        print(text, end="", flush=True)
```

The loop over `stream.text_stream` prints each piece of text without a newline and flushes it immediately.